**Our users keep seeing the same "Please enter your name" form pop up again on every poll of an MCP task. Why does the server resend it?**

That repetition is expected under the MCP Tasks Extension proposal SEP-2663 (created 2026-04-27). The `inputRequests` field in a `tasks/get` response is effectively a point-in-time snapshot of all outstanding server-to-client requests for the task. If your client polls again before the user has answered, the request is still outstanding, so the server includes it once more even though the client has already seen it. Clients are advised to deduplicate `inputRequests` that share a key, for the sake of the user experience. If the form arrived under the key `name`, show it once and skip later entries with that key.